A team that plans to redesign its system during a language migration has two edits to make when using the Claude Code Migration Kit: swap in its own ARCHITECTURE.md for the rulebook's opening scope rules, and remove the bakeoff from Step 2. The edits are needed because the default posture is structure-preserving, with agents "translating, not improving" and with architecture, data structures and file boundaries unchanged unless a rule makes an exception. That default is set in "Scope and posture," Section 0 of `templates/RULEBOOK.md`.